A hotel chain runs a booking-assistant agent around the clock. Its operations lead proposes moving to the newest server version on a Tuesday afternoon and simply switching back if guests complain.

For self-hosted Claude Managed Agents, an upgrade from an earlier release to 0.20.0 doesn't work that casually. The server is unavailable while releases are switched, so the team needs to plan a maintenance window. The upgrade also includes a migration, meaning a change to the database schema, and that change can't be undone.

Switching back therefore has a possible cost. A rollback might require restoring a database backup, and a restore loses everything written after that backup was taken. If the hotel chain backed up during the window and restored two days later, those two days of writes would be gone.